**Short progress labels instead of a thinking summary**

For a chat or agent interface where users watch Claude Sonnet 5.6 work, brief labels naming the current activity can serve as a progress indicator. The Claude API can stream such labels, and they stand in for the summary of the model's thinking. Availability is beta, covering Claude 4 and later models. These labels are called thinking titles, and the setting that requests them is `display: "titles"`.